**`errored` batch items and the history-editing check**

`errored` is the result a Message Batches API item gets on a history mismatch only when the request sets `prefix_mismatch_behavior: "error"`. A history mismatch means a resent thinking block whose system prompt, tools or earlier messages have changed. With the field unset, the batch default drops the failing blocks or, on some models, can let them through, and the item doesn't fail. The field sits under `thinking.block_binding` and needs its beta header:

```
anthropic-beta: thinking-binding-controls-2026-08-01

thinking: {type: "adaptive", block_binding: {prefix_mismatch_behavior: "error"}}
```